**How to look up Anthropic's compliance credentials and request the documents**

1. **Identify the product you use.** The Claude Help Center's list of Anthropic's certifications applies to commercial products, with Claude for Work and the Anthropic API as the named examples. If you are on Claude Free, Pro or Max, that list is not the one written for you, because consumer products are covered separately.

2. **If you use Claude Code, check the account behind it.** Claude Code used by an account on a consumer plan such as Free, Pro or Max is grouped with the consumer products, so the commercial list does not describe that case.

3. **Note the exact wording of the credential you are asking about.** For commercial products, Anthropic's SOC 2 entry includes both types: SOC 2 Type I & Type II. The HIPAA entry is worded as a "HIPAA-ready configuration", and it comes with the note that a BAA is available. Using these names as written keeps your request clear.

4. **Go to Anthropic's Trust Portal.** The Help Center list gives the credentials by name only. The Trust Portal is where Anthropic directs people for more information about them.

5. **Request copies there.** The same Trust Portal handles requests for copies of Anthropic's compliance documentation, so reading further and asking for the paperwork both start in one place.